Tomás is the only lawyer at a small games studio, and his working day runs through his inbox and his meeting schedule. He wants to know which mail and scheduling tools the plugin he is setting up comes ready for, since the studio may change providers.

In the Legal Productivity Plugin from Anthropic's knowledge-work-plugins repository, these are two separate connector categories. For `~~calendar`, the placeholder for whatever calendar tool a user connects, the included MCP server is Google Calendar. For `~~email`, the included server is Gmail. Microsoft 365 is listed as another option for both categories. The plugin's workflows refer to the category rather than the product, and any MCP server in a category works. If the studio moves to Microsoft 365, Tomás can connect it for calendar and for email instead of the two included servers.